**Which columns belong in the final comparison from a Claude API latency search on an eval?**

Put the baseline (today's setup), the two results and their ties side by side, with:

- seconds at the chosen percentile
- the second wait, if the search limits a second latency measure
- quality
- cost per task
- the number of full passes

Under each result, list every kept change's share: how seconds, quality and cost per task moved when that change alone was removed. If the search ended before some change was removed, show that change's own measured ratio and label it as such. Don't run more paid requests to close the gap, since nothing more is billed just to fill in the report.